**Q: I'm building a preferences screen on the Zoom Video SDK for Linux, with settings, a device list and an audio check. What should I be looking at?**

Two groups of classes in the Zoom plugin's Linux API reference match that. The settings helpers are `IZoomVideoSDKAudioSettingHelper` for audio settings, `IZoomVideoSDKVideoSettingHelper` for video settings and `IZoomVideoSDKShareSettingHelper` for share settings. A fourth member of that group, `IZoomVideoSDKTestAudioDeviceHelper`, is for audio device testing.

The devices themselves are represented by `IZoomVideoSDKCameraDevice` (camera), `IZoomVideoSDKMicDevice` (microphone) and `IZoomVideoSDKSpeakerDevice` (speaker). `IVirtualBackgroundItem`, which represents a virtual background item, is listed with the devices too.